`systemMessage` is a field that a Claude Agent SDK hook, a callback run in response to an agent event, can return to show a message to the user. It isn't addressed to the model, so it is the wrong place for information that the agent should act on. A hook that needs to pass context to the model returns `additionalContext` instead.